**Why hasn't my outcome been evaluated while the workflow is going?**

*I defined an outcome on my Managed Agents session, the agent kicked off a workflow run, and nothing is being evaluated. Did the outcome get dropped?*

What you see is expected. In Claude Managed Agents (beta), when a session has an outcome defined, no evaluation starts while a dynamic workflow run, the multi-thread job your agent started, is running.

Look for it after the run finishes. Following `workflow_run.status_ended`, the server sends the agent an ending notice, which is not itself an event, and the agent takes a turn on it. That turn can start an evaluation. So keep reading the stream past the run's end event instead of expecting evaluation midway through the run.